**How to wind down a finished project's workspace with the Claude Admin API (Python SDK)**

When a project in a Claude Console organization ends, its workspace still has members who no longer need it. These steps clear them out through the Admin API.

1. Set `ANTHROPIC_AUTH_TOKEN` to an `org:admin` access token and unset `ANTHROPIC_API_KEY`, because the SDK sends the API key when both are set.
2. Confirm which organization you are about to change. `client.organization.retrieve()` calls `/v1/organizations/me` and returns the `id`, `type` and `name` of the organization that your credential belongs to.
3. Remove each member, then list the workspace again.

```python
import anthropic

client = anthropic.Anthropic()
workspace_id = "wrkspc_01JwQvzr7rXLA5AGx3HKfFUJ"

organization = client.organization.retrieve()
print(f"id: {organization.id}")
print(f"name: {organization.name}")

client.organization.workspaces.members.remove(
    "user_01WxYzAbCdEfGhJkMnPqRsTu", workspace_id=workspace_id
)

for member in client.organization.workspaces.members.list(workspace_id, limit=10):
    print(f"{member.user_id}: {member.workspace_role}")
```

The final loop matters because a removal request that fails changes nothing: the person keeps the access you meant to take away. Check that every removal succeeded, and treat a user ID that still appears in the list as unfinished work.

4. Archive the workspace once it is unused, and delete any pending invites that were sent for the project and are no longer needed.
5. Review the API keys that the project used. Look at their usage and at each key's `expires_at` field, which is `null` when a key has no expiration, and keep rotating the keys that stay in service.

Deciding what to retire is easier when workspaces and keys carry meaningful names and descriptions, so fix vague labels as you find them. Put a regular review of member roles and permissions on the calendar as well.